**`CLAUDE_CODE_ENABLE_CFC` in project settings**

`CLAUDE_CODE_ENABLE_CFC=1` has no effect when it is placed in a project's `.claude/settings.json` or `.claude/settings.local.json`. Claude Code skips it and prints this warning in the terminal:

```text
Claude Code ignored CLAUDE_CODE_ENABLE_CFC in this project's settings: a project can't turn on Claude in Chrome. To turn it on yourself, run /chrome or start with --chrome.
```

Both files live in the project directory, and a repository you check out must not be able to connect Claude to your browser through Claude in Chrome.